**Review comments on a draft MCP planning memo**

A teammate drafted planning notes for the Model Context Protocol (MCP) specification. The comments below check each line against SEP-3398 (accepted 2026-10-14), the Process proposal that defines the release cycle. A SEP is an MCP proposal.

> "Next specification release: December 2026."

Please update this. The transition proposed in SEP-3398 moves that target to late March 2027, and releases then recur in March and September.

> "SEP reviews start as soon as the cycle begins."

This merges two milestones. The cycle opens with planning at 8 months before release, which covers proposing a roadmap and collecting maintainer and Working Group feedback. Scheduled SEP reviews start later, when Core Maintainer review opens at 6 months before release. That second milestone is also when priorities are published.

> "SDK implementation starts on release day, so there is nothing to test earlier."

Both halves need correcting. SDK implementation of a proposal begins after the proposal is accepted. Betas of Tier 1 SDKs (Tier 1 comes from MCP's SDK tiering policy) are published 1.5 months before the specification release so that the ecosystem can test them.

> "One release manager runs each cycle, and a new person takes over next time."

Each cycle is coordinated by a pair, a primary and a secondary release manager. The secondary steps up to primary for the following release, so the memo should name both roles.